**Q: Sending `inference_geo: "global"` from our Claude API workspace gives a 400. It was migrated from the legacy US-only opt-out, but our data residency requirements have since changed. What needs updating?**

**A:** The migration set `allowed_inference_geos` to `["us"]`, and a request for a geo outside that list returns a 400 error. To get global routing, with its better performance and availability, add `"global"` to the allowed geos and set `default_inference_geo` to `"global"`.

In the Claude Console, open `platform.claude.com/data-controls/residency`, select the workspace, and change the **Allowed** and **Default** menus under **Inference geo**. Click **Save**, then **Confirm**. With the Admin API, put both fields in an Update Workspace request:

```json
{
  "data_residency": {
    "allowed_inference_geos": ["us", "global"],
    "default_inference_geo": "global"
  }
}
```